Omar is assembling a Python agent for a data journalism desk. It should edit draft files, run calculations and read pages from the web. He has been writing each ability himself and asks which ready-made tools his SDK version knows about.

The Anthropic Python SDK added these dated tool versions:

- `text_editor_20250429` in version 0.53.0 (2025-06-09)
- `text_editor_20250728` in version 0.61.0 (2025-08-05)
- `code-execution-2025-08-26` in version 0.65.0 (2025-09-02)
- `web_fetch_20250910` in version 0.67.0 (2025-09-10)

The text editor tools fit the drafts, code execution fits the calculations, and web fetch fits the pages. Version 0.67.0 is the earliest release that follows all four additions. When copying identifiers, Omar should note that the code execution one uses hyphens while the other three use underscores.